`anthropic-review-broker-cases` and `anthropic-review-broker-aws` are the only Anthropic roles allowed to assume the review role with source identity `anthropic-efs-review-removal` on a customer-held Amazon S3 bucket in Claude Platform's Enterprise Frontier Safeguards (EFS). A source identity names the session's job, and this is the one identity on the role that can delete. Its S3 actions are limited to listing versions and permanently deleting versions under `review-cases/*`, `review-summaries/*` and `review-notices/*`. The CloudFormation template gives all the role's other grants to each of `anthropic-efs-review-cases` and `anthropic-efs-review-responses`.